**How do I give my Python agent its own function to call with the Claude Agent SDK?**

Write an async function and decorate it with `@tool`, imported from the `claude_agent_sdk` package. The decorator takes three arguments in order: a name, a description and a schema.

```python
from claude_agent_sdk import tool

@tool(
    "tool_name",
    "When to use this tool...",
    {"arg_name": str, "count": int}
)
async def my_tool(args: dict) -> dict:
    return {"content": [{"type": "text", "text": "result here"}]}
```

The name, `"tool_name"` here, is what the model sees. The description tells the model when the tool applies and guides its decision to call it. The schema is a dict that maps argument names to ordinary Python types such as `str` and `int`, and the SDK converts it automatically.